**Debugger walkthrough: four breakpoints in a Claude tool turn (Python SDK)**

Stepping through `process_user_input`, the method that handles each customer message in Anthropic's support chatbot example, shows how client-side tool use works on the Claude API.

**Breakpoint 1: the branch.**

```python
if response_message.content[-1].type == "tool_use":
```

Only the final content block is inspected. A `tool_use` block is Claude's request to run a tool, and it leads to the tool call and a second API request. With any other type, the method returns the first `"text"` block.

**Breakpoint 2: the dispatch.**

```python
result = self.handle_tool_use(func_name, func_params)
```

The two arguments are `tool_use.name` and `tool_use.input`. For the name `get_quote`, the handler calls `get_quote(**func_params)` and returns `f"Quote generated: ${premium:.2f} per month"`. An unknown name raises "An unexpected tool was used".

**Breakpoint 3: two appends, in order.**

```python
self.session_state.messages.append(
    {"role": "assistant", "content": response_message.content}
)
self.session_state.messages.append(
    {
        "role": "user",
        "content": [
            {
                "type": "tool_result",
                "tool_use_id": tool_use_id,
                "content": f"{result}",
            }
        ],
    }
)
```

Claude's own turn is recorded first. The tool's output follows under the `user` role, inside a `tool_result` block whose `tool_use_id` repeats `tool_use.id` and whose `content` is a string.

**Breakpoint 4: the saved reply.**

```python
self.session_state.messages.append(
    {"role": "assistant", "content": response_text}
)
```

Compare this entry with the assistant entry from breakpoint 3. The tool request was stored as the whole list of content blocks, while the reply meant for the customer is a plain string copied from the first text block of the follow-up response.